Several agents are cataloguing a codebase at once, all adding rows to the same table, and the developer watching them notices the row count has stopped moving. She has to find out by eye which one is stuck.

The run notes of Anthropic's Claude Code Migration Kit describe this failure from Run 2, the C → Rust port on 2026-06-11. Five parallel inventory classifiers contended on one shared TSV (tab-separated values) file. One stalled in the middle of an append, and nothing caught it until the user noticed.

The kit's fix was shard-then-merge: the work is split into shards that are merged afterwards, instead of every agent appending to one file. Progress is confirmed with mechanical `wc -l` line-count receipts, and the kit added a self-healing progress invariant. This was one of 13 findings about the kit from that run, all since fixed.